A language-tutoring app on Claude Fable 5.1 manages long lessons with three home-made tricks. It slips "reply in Spanish" into the newest message and strips it out on the next turn. It condenses old exercises where they sit. It swaps the system prompt when the student moves up a level.

All three are history changes that fail the Claude API's prefix check: injecting and removing per-turn reminders, summarizing older turns in place, and changing the system prompt mid-session. The check passes a thinking block (the model's thinking in an assistant turn) only while everything before it is unchanged.

The same edits also invalidate the prompt cache from the changed point onward. The app can instead send reminders as turn-scoped system messages, change instructions with a mid-conversation system message, and leave trimming to server-side compaction or context editing.